Snake_case array keys are everywhere in an older PHP inventory system for a bicycle rental company. Its maintainer is adding bulk generation of maintenance checklists with Claude and asks two things: may the identifier on each request follow that same style, and under what name does it come back?

For the Message Batches API in the Claude PHP SDK, the request side accepts either `customID` or `custom_id` as the key. The result side has one name, the property `customID`, whichever of the two was used when submitting.

```php
$batch = $client->messages->batches->create(requests: [
    ['custom_id' => 'req-1', 'params' => [...]],
    ['customID' => 'req-2', 'params' => [...]],
]);

// after processingStatus === 'ended'
foreach ($client->messages->batches->resultsStream($batch->id) as $entry) {
    echo $entry->customID, "\n";
}
```

A third spelling, `customId`, must be avoided: it is sent as written, and the request then has no `custom_id`.